**Allow once** is the option for approving a single change when Claude asks permission to use the Google Drive connector, for example to create a file or share one it created. Read the request first, then select **Allow once** to approve that change. The approval covers nothing further, and Claude asks again next time.